**The Microsoft Ads by Markifact plugin says "Verified." That's about who the developer is, correct?**

Yes. In the Claude marketplace, the developer tier shown for Microsoft Ads by Markifact is Verified, and the marketplace defines the label this way: "Verified plugins come from developers whose identity Anthropic has verified." The developer in this case is Markifact, which made the plugin for creating, managing and reporting on Microsoft Ads in Claude. The definition concerns the identity of the developer behind the plugin, and Anthropic is the party that did the verifying.